**Listing projects from the new projects experience through analytics in Ruby**

Ruby code that needs an analytics list of the projects in the new projects experience depends on a beta feature that shipped on 2026-12-03. An error code named `organization_url_fetch_disabled` was the only other feature released that day. Both came in Anthropic Ruby SDK 2.17.0, so that is the first version to include them.